**Is the transcript a log uploaded from the user's machine?**

*I pictured the Compliance API serving a cleaned-up copy of what Claude Code showed on screen.*

It is neither cleaned up nor a screen log. For local sessions (those running on users' machines, in Claude Enterprise organizations), the Compliance API rebuilds the transcript from the Claude API calls captured during the session. That reconstruction gives you four kinds of content: user prompts, assistant text, tool calls, and the text portions of tool results. Non-text parts of tool results are not returned.

The included content appears as it was sent, with size truncation as the only alteration. No redaction step runs, so a password, a URL, or personal data that passed through a prompt or a tool's text output is readable in the transcript. Handle it as sensitive.